**Another team owns our AWS permissions, and getting model-list access sorted will take weeks. Is there some way to tell our self-hosted Claude Managed Agents server about the new model by hand in the meantime?**

There is: add a model entry to the server's settings. With `inference.provider` set to `bedrock` or `anthropic`, the server normally finds a model newer than its release in the provider's model list. When it can't read that list, saving an agent fails with `model is not supported`. A model entry lets the server use the model without the list.

Give the entry an `effort_default`, since the model can otherwise inherit an earlier model's default effort level. Restart your servers for the change.